**Proactivity controls in Claude Tag**

Proactivity controls in Claude Tag let Claude reply to channel messages in which nobody @-mentioned it. Claude reads the channel continuously, so it can recognize a message that asks something it can answer or describes work it can pick up. Having automatic replies on for a channel does not mean a reply to every message: Claude weighs each one and decides whether to jump in.